**Linking Claude Code and Cursor to an Intent Layer**

Getting AI agents to "build the right thing, not just any thing" is the goal that one Claude marketplace listing states for its server. To that end, the server links agents to a product team's Intent Layer, the listing's term for what they connect to. Claude Code and Cursor are the two agents named, and other AI agents are included as well. This is the Pathmode MCP Server, from the Pathmode plugin.